**What exact JSON and header unblock a rejected thinking block?**

*Claude Fable 5.1, Claude API, 400 "bound to a different conversation". I set something and now it complains about a header.*

The request needs two pieces. The body setting drops the invalid thinking:

```json
{
  "thinking": {
    "type": "adaptive",
    "block_binding": {
      "prefix_mismatch_behavior": "drop_block"
    }
  }
}
```

The beta header enables it:

```text
anthropic-beta: thinking-binding-controls-2026-08-01
```

In an SDK, call the beta Messages method and pass that beta. An error that still asks for the header means the header didn't arrive. Send both pieces on every later request in the conversation. Dropping can cost more and can affect output quality and latency. Skip this route and remove the thinking by hand if you removed a secret, personal data, or injected text, or if your requests turn thinking off.